Brand.ai, a brand management company building on Claude, has a stated aim of replacing the brand book, the fixed document of brand guidelines. "We want to build something that makes traditional brand books obsolete," co-founder Chelsey Susin Kantor said in Anthropic's case study. "A dynamic system where brands can grow and adapt while staying true to their core identity." Co-founder Michael Carter predicted that AI tools will eliminate the overhead of brand bureaucracy and free teams to build stronger brands.